Fable 5.1 and Fable 5.2 each have an Anthropic prompting guide with its own baseline. The Claude Fable 5.1 guide (also Claude Mythos 5.1) compares against Claude Fable 5 on effort levels, finishing long tasks, user-facing progress updates, passing thinking blocks back unchanged, tool-call batching in agent loops, search triggering at low effort, formatting and writing density. The Claude Fable 5.2 guide (also Claude Mythos 5.2) compares against earlier models in areas such as approvals, code ownership, subagent delegation, caution that builds up, final reports, and prompts and harnesses designed for earlier models.